Five possible mechanisms could explain why a compound works in one cell line and fails in another, and Anselm, a computational pharmacologist, has to narrow them down. His current method is a bookmark folder of scattered scientific utilities, some of doubtful quality, which he tries one after another.

ToolUniverse, an integration offered with Claude for Life Sciences, suits this kind of open-ended search. It gives Claude access to a library of 600+ vetted scientific tools. With them Claude can explore a large hypothesis space, compare competing hypotheses such as Anselm's five mechanisms, and iterate through fast-to-slow cycles of analysis.

To use it, Anselm needs the Claude Desktop App, because ToolUniverse is available as a Desktop Extension, accessed through that app. He downloads the app first and works with ToolUniverse from there.